No scope selection separates keys that can work with Safety Cases from keys that cannot on Claude Platform. While the beta Safety Cases API is available to an organization, access comes with every new key of the admin type. The controls an organization does have are restricting who may create and keep those keys, and removing any it has no use for. The key in question is the Console Admin API key, which an organization admin creates after the Compliance API has been turned on.